**Repairing a vague prompt: a worked case**

To fix a system prompt with loose responsibilities, no process and no output format, an author can name exact duties (spotting missing type annotations and improper 'any' usage, recommending improvements with examples), number the steps from reading files with the Read tool to listing findings with file:line references, and define the report:

```markdown
## Type Safety Report

### Summary
[Overview of findings]

### Issues Found
- `file.ts:42` - Missing return type on `processData`
- `utils.ts:15` - Unsafe 'any' usage in parameter

### Recommendations
[Specific fixes with examples]
```

This sample TypeScript agent comes from `system-prompt-design.md` in the plugin-dev plugin for Claude Code.